An MCP tunnel fits the case where Claude has to use a Model Context Protocol (MCP) server that can't have a public endpoint. The tunnel gives Claude a path into the private network where that server runs, so the server doesn't have to be published on the internet. Tunnels are offered in Claude Enterprise and, as a research preview, on Claude Platform.